# Decision guide: what happens to newly generated Brand Voice guidelines

Tribe AI's Brand Voice plugin for Claude Cowork includes a guideline-generation skill that produces brand voice guidelines and then tells Claude how to store them. The right action depends on a few checks.

**Is a working folder set?**
If not, Claude is told to skip the file save. It should let the user know that the guidelines will only be available in the current conversation.

**A working folder is set. Which directory does the path start from?**
It always starts from the user's working folder. The skill warns that the agent's working directory may not be the user's project root, and it singles out Cowork, where plugins run from a plugin cache directory. Claude is instructed to confirm the working folder path before it writes.

**Does `.claude/brand-voice-guidelines.md` already exist in that folder?**
- If it does, the old file is archived first. Claude renames it to `brand-voice-guidelines-YYYY-MM-DD.md`, using today's date, in the same directory, and then saves the new guidelines under the standard name.
- If it does not, there is nothing to archive, and the new guidelines are saved to that path.

**Does the user want to write content right away?**
No file load is needed. The guidelines are already present in the conversation, so `/brand-voice:enforce-voice`, the plugin's command for creating content with the guidelines, can use them immediately.